**Azure-side team, AWS-side team: can both use the Messages API?**

*Half our company deploys through Microsoft Foundry and half through AWS. Is the Claude Messages API a beta on either one?*

It is stable for both groups. Microsoft Foundry lists the Messages API as stable. On the AWS side there are three entries, each of them stable: Claude Platform on AWS, Amazon Bedrock, and Amazon Bedrock (bedrock-runtime). Should a third team choose Google, Claude Models on Google Cloud is stable in its Anthropic managed form and in its Google managed form. Adding the Claude API itself brings the total to seven platforms on which the Messages API has stable status.